What Claude can see of a team's sales data matches what the individual user can see: every call is limited to one workspace and follows that user's own permissions, and private spaces remain private. No new workspace is needed, since the existing one is used. These are the access rules of the Claap plugin in the Claude marketplace, which connects Claude to a user's Claap workspace.